Invoices drafted by a landscaping firm's agent should land in `/srv/shared/invoices`, the folder the office manager opens each morning. At present a script hunts for new files and copies them over. With self-hosted sandboxes in the Claude Managed Agents beta, the way to collect final deliverables is to put the full path of a directory in the agent's system prompt, choosing one that the worker's file tools can write to.

A directory inside the working directory qualifies, for example `/workspace/outputs` when the working directory is `/workspace`. The firm's shared folder lies outside it, which is possible only with an SDK worker. The developer adds the folder to `allowed_roots` in Python, `allowedRoots` in TypeScript, or `AllowedRoots` in Go. With the `ant` CLI worker, the output directory has to sit inside the working directory.